Being logged out of Claude on every device, then seeing a partly empty chat list, is normal right after moving a personal account into a Team or Enterprise workspace. Log in again using the email address you had before. While the list catches up, you can find a conversation immediately by searching for its title. The account migration itself typically finishes within a few minutes.